An advertising agency's prompt-screening server restarts now and then. Its developer must decide whether staff keep using Claude during those gaps or wait until screening returns.

Inference hooks, the Claude Enterprise feature that holds requests for a verdict from an AI security server, settle this under **Failure handling**. The **Mode** setting applies while the server is unreachable or its verdicts time out. **Block the request** fails closed: inference stops when no verdict can be delivered. **Allow the request** fails open: the request continues to the model with no inspection. If uninterrupted work matters more to the agency, the second option fits, and if a gap in screening is worse, the first does.

The dropdown also lists **Shadow mode**. That choice exists for rollout, with a deny blocking nothing, and isn't a failure policy.